Fatima is an IT administrator who writes small C# utilities for her company. For calls that concern the company's Anthropic organization as a whole, she has been assembling HTTP requests by hand, while the rest of her code goes through the Claude library that the team installed for Amazon Bedrock in July 2026.

The calls she has in mind are Organization API endpoints. The Anthropic C# SDK's Anthropic.Bedrock package added support for Organization API endpoints in version 0.13.0, released on 2026-08-26. Her July install is 0.11.0 from 2026-07-16, and 0.12.0 from 2026-08-19 also came before the addition, so neither is recent enough. Fatima should move the Anthropic.Bedrock reference to 0.13.0 or a later version to get the SDK's support for those endpoints.